Olivia curates a catalog of Claude Code add-ons for her game studio. She had tested one add-on at a particular point in its git history and wanted colleagues to receive exactly that version. She also had so many installed that finding one in the list took a while.

Claude Code 2.1.14 addressed both needs. It added support for pinning plugins to specific git commit SHAs, the identifiers of individual commits, which allowed marketplace entries to install exact versions. Olivia's marketplace entry could therefore be pinned to the commit she had tested. The same release added search to the installed plugins list: a user types to filter the list by name or description. When Olivia forgets what a plugin is called, a word from its description narrows the list.